**Questions and answers: picking up a Managed Agents event stream again in Go**

*What does a Go client do when it rejoins a running Claude Managed Agents session?* It lists the session's past events first, remembers their IDs, and then tails the live stream, ignoring anything the list already contained. Both calls live under `client.Beta.Sessions.Events` in the Go SDK's beta namespace.

*If history is read first, why does the stream call come earlier in the code?* Opening and reading are separate steps. `StreamEvents` is called before the listing so that the stream is open and buffering while the history pages load. Reading from it starts only afterwards.

*How is the history collected?* `ListAutoPaging` returns an iterator that fetches pages for you. Each ID goes into a set, and `history.Err()` is checked once `Next()` returns false.

```go
stream := client.Beta.Sessions.Events.StreamEvents(ctx, session.ID, anthropic.BetaSessionEventStreamParams{})
defer stream.Close()

seenEventIDs := map[string]struct{}{}
history := client.Beta.Sessions.Events.ListAutoPaging(ctx, session.ID, anthropic.BetaSessionEventListParams{})
for history.Next() {
    seenEventIDs[history.Current().ID] = struct{}{}
}
if err := history.Err(); err != nil {
    panic(err)
}
```

*What happens to each live event?* The loop takes `stream.Current()` and looks up its `ID`. A known ID is skipped with `continue`. An unknown ID is added to the set, and the event goes to a type switch on `event.AsAny()`, where a `BetaManagedAgentsAgentMessageEvent` can have each `block.Text` printed. After the loop, `stream.Err()` is checked.

*Is recording IDs all that the history is for?* No. A tool call in the history with the evaluated permission `ask`, no confirmation and no result is still waiting, and the client has to allow or deny it.